An afternoon spent hunting for a malformed request turned up nothing. The wedding seating planner calls Claude Opus 5.6 through Amazon Bedrock with a JSON schema for tables and guests, and the same request body sometimes works and sometimes returns a 400.

The request can be perfectly valid. With structured outputs on Claude Opus 5.6 and Claude Sonnet 5.6, output that never matches the schema normally yields a 200 with `stop_reason: "schema_enforcement_failed"`. Amazon Bedrock reports that failure as a 400 instead, or as an `error` event when the response is streamed.

Treat this error like the stop reason. Discard the output, run none of its tool calls, and send the request again, knowing that server tools can run again. If the second attempt fails as well, check that the prompt and the schema ask for the same keys and values.